`coworkEgressAllowedHosts`, a list of allowed hosts in Claude Desktop's managed configuration, began to govern Code-tab preview pages in v6.6395.0 (2026-11-17). While `builtinBrowserEnabled` was off, any list other than `*` limited those pages to the listed hosts and loopback addresses. An empty list counted as such a list and applied the limit. An unset list did not.